**Q: We run MCP over a transport that is neither HTTP nor stdio. Which authorization rules apply to us?**

The Model Context Protocol (MCP) specification, version 2026-07-28, splits authorization guidance by transport. HTTP-based implementations SHOULD conform to the MCP authorization specification, and STDIO implementations SHOULD NOT follow it, taking credentials from the environment instead. Your case is the third category, alternative transports. Authorization is optional in MCP, but if you support it over such a transport, you MUST follow the established security best practices for that transport's protocol. This requirement is a MUST, which is stronger than the SHOULD and SHOULD NOT used for the other two transport types.